**Q: Running Claude Desktop 20.24353.0 on third-party (3P). If I set a task to Skip all approvals, does that cover websites in Claude in Chrome too, or only other actions?**

A: It covers most websites. In Claude Desktop 20.24353.0 or later on 3P, when a task is in **Skip all approvals**, Claude uses most sites through Claude in Chrome, Anthropic's extension for Google Chrome and Microsoft Edge, without asking you first.

The mode doesn't remove every check. Claude still asks before each action on a site that Anthropic rates as high-risk, and it can't use any site your admin has blocked. Earlier versions, such as 20.10192.0 to 20.12914.0 and 20.3155, follow different rules for these tasks.